**Settings helpers in the Zoom Video SDK for Linux**

The settings helpers are a group of three interfaces in the Zoom Video SDK for Linux, placed by the Zoom plugin's video-sdk skill among the feature helpers under the `IZoomVideoSDK` singleton. `IZoomVideoSDKAudioSettingHelper` is obtained with `getAudioSettingHelper`. `IZoomVideoSDKVideoSettingHelper` is obtained with `getVideoSettingHelper`. The third, `IZoomVideoSDKShareSettingHelper`, is obtained with `getShareSettingHelper`.